**My sandbox vendor hasn't published a Claude Managed Agents guide. Does that rule it out for self-hosting?**

It doesn't. For self-hosted sandboxes in Claude Managed Agents (beta), you can build a worker on any sandboxing platform. Providers such as Cloudflare, Daytona, and Modal publish their own guides, but having a guide isn't a requirement.

The worker is a process on your infrastructure that serves a `self_hosted` environment, which acts as a work queue. It claims a queued session, runs each tool call that Claude requests, and posts the result back to Anthropic. The `ant` CLI and the Python, TypeScript, and Go SDKs include prebuilt workers. On Claude Models on Google Cloud (Anthropic managed), you write your own worker instead.